**Design note: what Claude handles and what you handle in a desktop cleanup**

Organizing files with Claude in the Claude Desktop app divides the work between Claude and the person who owns the files.

*Claude's part.* Claude does the reading and sorting. It goes through stray screenshots, oddly named project folders and downloads left where they landed, and files them by what is inside them. The result is a clean folder structure and a summary stating what went where.

*Your part before the task.* You decide the scope. Nothing requires a first attempt to cover the entire desktop. Someone who is nervous about that much access can grant Claude just the Downloads folder or just the Documents folder, see how the process works, and expand access afterward.

*Your part after the task.* You verify the outcome. The summary carries a "Cleaned up" list of what was removed, and the job shouldn't be treated as finished until you have confirmed that the list contains only real junk. Opening one or two files in the new folders shows whether they sit where you would look for them. The depth of this review should follow the stakes: glance over screenshots, and look more carefully at a contract or a tax form.

*Shared work going forward.* One cleanup helps, but a system keeps things tidy over time. You can continue the conversation and ask Claude to set up folder conventions that you can maintain yourself, for instance a Downloads folder plus a simple scheme for where new files belong, so that the clutter doesn't build up again.